Streamed calls are something a model gateway has to accept for as long as streaming is on in self-hosted Claude Managed Agents. A gateway that refuses them makes every turn fail, not just the long ones. The first remedy is to get the gateway to accept streamed calls. Turning off streaming is the fallback, and it requires the `gateway` provider with `inference.gateway.streaming` set to `false`, after the read timeouts of the gateway and its proxies are raised to match `limits.model_call_timeout` (20 minutes by default).